**Showing the user Connect buttons for MCPs**

When a user needs to install or connect an MCP during plugin customization, a tool call can put a Connect button in front of them, one button per MCP. The call identifies the MCPs by a list of UUIDs:

```json
{ "directoryUuids": ["uuid1", "uuid2"] }
```

The tool that renders this interface is named `suggest_connectors`, and it is documented in the cowork-plugin-customizer skill of Anthropic's knowledge-work-plugins GitHub repository.